While designing a database table for a pet-supply store's ordering agent, a developer adds two columns, "outer verdict" and "inner verdict", in case they ever disagree.

One column is enough. Under the `auto` permission policy of Claude Managed Agents, where the server evaluates each tool call, the outcome is written twice on the tool-use event:

```json
{
  "evaluated_permission": "ask",
  "evaluation": {
    "type": "auto",
    "evaluated_permission": { "type": "ask", "reason_code": "indeterminate" }
  }
}
```

The top-level `evaluated_permission` is a string. The nested `evaluation.evaluated_permission` is an object, and its `type` always equals that string. What the nested object contributes is `reason_code`, which it carries for `ask` and `deny` outcomes. The better second column is therefore a nullable reason: filled for `auto` pauses and denials, empty when the server determined the call safe and the nested object is just `{"type": "allow"}`.